**Claude Code availability booleans in the Compliance API**

The effective organization settings from GET `/v1/compliance/organizations/{organization_id}/settings` include these true/false entries, each shown with its admin label:

- `claude_code_desktop_enabled` ("Desktop", for Claude Code): members can use Claude Code in the Claude desktop app.
- `claude_code_web_enabled` ("Cloud sessions"): members can use Claude Code in cloud sessions.
- `claude_code_fast_mode_enabled` ("Fast mode"): members can use fast mode in Claude Code.
- `claude_code_workflows_enabled` ("Dynamic workflows"): members can run dynamic workflows in Claude Code.
- `claude_code_security_enabled` ("Turn on for your organization", for Claude Security): Claude Security is on.